An engineer designing the database for a freelance-invoicing tool sketches a table with several Claude account links per person, each tied to the company that person works for. The platform's model is simpler than that. In Sign in with Claude (beta), the lasting link between an app and a user's Claude account is called a sign-in connection. For sign-ins that ask only for sign-in scopes, the connection belongs to the user and not to an organization. Each user also has at most one sign-in connection with a given app. The invoicing tool can therefore drop the company column and keep one connection record per user. A freelancer who signs in again with offline access, the approval that lets the app keep its access, retains the same connection ID and does not gain a second connection.